**Q: My team keeps a planning write-up that changes all the time. I assumed Claude Docs is just me and Claude drafting something once. Is that right?**

Not quite. Claude Docs lets you write a document with Claude and with your team, and keep it up to date as it changes, so a planning write-up that keeps shifting fits what it is meant for. Anthropic announced it on September 16, 2026 as part of a beta that also covers Claude Design and Claude Slides. You can request a document in any Claude conversation or from the Artifacts tab and edit it with Claude or directly. The Docs template is in beta on paid plans.